When a plant joins two datasets on a shared key, some rows are left without a partner, and those leftovers usually hide a real business problem. Tallying them as a nuisance misses that. To bring the problems out, each unmatched row can be assigned to one of eight mismatch classes, with every class reported on its own, showing a count together with example rows. This is how `data-consolidate`, a skill in Anthropic's Claude for Manufacturing plugin, handles join failures.